**Admin scope at login?**

*I sign in with `ant auth login`. How do I ask for organization admin permissions?*

Add the `--admin` flag:

```
ant auth login --admin
```

Version 1.39.0 of the Anthropic CLI (`ant`), released 2026-10-07, added this flag to the login command. With it, the login requests the `org:admin` scope. Note the two spellings: the flag you type is `--admin`, and the scope it asks for is `org:admin`, with a colon. Releases before 1.39.0 don't include the flag, so upgrade the CLI if your installed version is older than that.